**`--prompt-suggestions` in Claude Code**

The `--prompt-suggestions` flag makes Claude Code emit a `prompt_suggestion` message, which contains a predicted next user prompt. The message follows each turn that generates a suggestion, and very short conversations can produce none at all. Three other flags are required alongside it: `--print` (or `-p`), `--output-format stream-json`, and `--verbose`.

```bash
claude -p --prompt-suggestions --output-format stream-json --verbose "query"
```